`header` and `body` are the two boolean fields of `injection_location`, an object that an `environment_variable` credential in a Claude Managed Agents vault (beta) may include. Such a credential puts an opaque placeholder in the sandbox, and the real secret replaces it as a request leaves. `header` governs substitution into request headers, and `body` governs substitution into the request body. The object is optional and sits at the same level as `networking`, not inside it. Self-hosted sandboxes do not yet support this credential type.

```json
{
  "networking": {"type": "limited", "allowed_hosts": ["api.notion.com"]},
  "injection_location": {"header": true, "body": false}
}
```